**My team runs on Google Cloud, the Anthropic-managed option. I want a memory store's version history, but I'm unsure how the project and workspace get passed. Headers?**

Both belong in the URL path. On Google Cloud (Anthropic managed), the beta List Memory Versions endpoint takes a GET request at:

```
https://claude.googleapis.com/v1/projects/$ANTHROPIC_GOOGLE_CLOUD_PROJECT/locations/global/workspaces/$ANTHROPIC_GOOGLE_CLOUD_WORKSPACE_ID/invoke/v1/memory_stores/$MEMORY_STORE_ID/memory_versions
```

Reading from left to right, the host is `claude.googleapis.com`, your project follows `/v1/projects/`, the location is `global`, and your workspace ID follows `/workspaces/`. After `/invoke` comes the ordinary endpoint path, `/v1/memory_stores/$MEMORY_STORE_ID/memory_versions`, where the store ID is a `memstore_...` value. You fill in three variables in total: project, workspace and store.